A software-asset inventory sorts a company's Claude organizations into chat workspaces and developer accounts by guessing from their names. An organization called "Acme Labs" defeats the guess.

Records from the Compliance API List organizations endpoint (`GET /v1/compliance/organizations`) state the kind directly in `organization_type`:

| Value | Kind of organization |
| --- | --- |
| `claude_enterprise` | claude.ai organization on the Enterprise plan |
| `claude_team` | claude.ai organization on the Team plan |
| `claude_platform` | Claude Console organization |
| `null` | Any other kind, such as a claude.ai organization on another plan |

The inventory can switch on this field and place `null` in an "other" category. Anthropic can add values, so the parser should not fail on a string it has never seen. An unrecognized value gets the same handling as `null` and lands in that "other" category too.